Marketing to 120 micro-industries and eight customer segments called for personalization that the old one-to-many campaigns at Cox Communications could not reach. Cox's answer writes the campaign brief, plans the work and tailors content using a shared knowledge base, weighing a customer's product count, product usage and local competitive intelligence. It is called CAMI (Content and Audience Mapping Intelligent assistant), the marketing member of the "ami" agent suite, whose name is French for friend. A Claude case study dated June 29, 2026 describes it.